`ApiErrorKind::RateLimit` identifies a rate limit among Claude API errors in the Anthropic Rust SDK (beta). A failed call returns a `CallError`, whose `CallError::Api` variant holds errors from the API. A match guard compares `error.kind()` with `ApiErrorKind::RateLimit`, and a final arm passes every other failure on to the caller.

```rust
match client.messages().create(params).await {
    Ok(message) => println!("{}", message.text()),
    Err(CallError::Api(error)) if error.kind() == ApiErrorKind::RateLimit => {
        eprintln!("Rate limited: {error}");
    }
    Err(error) => return Err(error.into()),
}
```